# Reading plugin history: order, page size and what each read costs

Reviewing what has been published to a Claude Enterprise organization is mostly list work. With the Plugins API, a reviewer lists plugins through `GET /v1/organizations/plugins`, then each plugin's history through `GET /v1/organizations/plugins/{plugin_id}/versions`.

All lists are sorted newest first, so recent releases lead the first page. Page size comes from `limit`, which is 20 when omitted and cannot go below 1. Versions and marketplaces allow up to 1,000 rows, while plugins, installation settings and shares stop at 100.

Row count is a poor end-of-list test on List plugins. That endpoint may send fewer than `limit` rows, even zero, while its `next_page` cursor is still set. The SDK list iterators keep requesting pages in that case, with PHP as the exception, and so does the CLI unless `--format raw` is used. Callers in PHP or cURL fetch each page themselves, sending `next_page` back as `page`.

Each page is one request against the read limit of 300 per minute per organization. Reads are all `GET` endpoints plus marketplace validation. Writes have a limit of 60 per minute and cover creating a plugin or version, changing the served version (the one members receive), deleting, setting or removing an installation setting, and updating a marketplace. A review that only lists and downloads leaves the write allowance untouched.

Extra keys add no allowance, because counting spans all of the organization's keys, apart from its other Admin API limits. When a read passes `organization_id`, the organization in which the key was created is the one charged. A key with no organization of its own draws on the parent organization's limit.